**Q: A `navigate` call from Claude arrived with `url` set to "back", and my parser rejected it as malformed. Bug?**

No, it's valid. In the Claude API's browser use tool (`browser_toolset_20260801`), `navigate` accepts the history keywords `"back"`, `"forward"`, and `"reload"` as well as `http` and `https` addresses, with an optional `tab_id`. Your executor, the application code that drives the browser, should check those keywords first. Then assume `https://` when the scheme is missing, and answer every other scheme (`javascript:`, `file:`, `data:`) with an error result. Use a URL parser, not a prefix match, because the API doesn't filter these URLs for you. On success, reply with a brief acknowledgment, and add a `browser_state` block, which reports tab details, whenever the tab's title or URL changed.